**A memory deleted from the store comes back**

You delete a memory from a memory store and later find it there again. This can happen when a Claude Managed Agents session in a self-hosted sandbox has the store attached with `access: "read_write"` and the local file changed between the same two syncs as your deletion. The worker treats this as a conflict and resolves it by recreating the memory from the sandbox's file, reversing the store-side deletion. Memory stores in self-hosted sandboxes are in beta.